**`fallbacks` with the thread helper over many turns**

`fallbacks` enables server-side fallback, which is available with message threads (beta) on the Claude API. The API stores no turn that a fallback model writes. For as long as a fallback model keeps answering, the SDK thread helper therefore sends a new create request with the full conversation each turn. One response from the model you requested puts it back on continue requests. If you'd rather settle on the fallback model, start a new thread from the helper's params, set `model` to that model, and omit `fallbacks`.